Out of the box, the proxy in a Claude Enterprise MCP tunnel stack can connect to addresses in `10.0.0.0/8`, `172.16.0.0/12`, and `192.168.0.0/16`. Suppose an operator writes a custom list that holds only one new range, while other MCP servers sit in `10.0.0.0/8`. Those servers are no longer covered, because the custom list replaces all three defaults, and the fix is to list `10.0.0.0/8` too. The `mcp-proxy` field that holds these IPv4 addresses or ranges is `upstream.allowed_ips`.